**Reference card: `product_surface` on local sessions**

`product_surface` (string or `null`) names the product behind a session returned by the Compliance API's local session endpoints, which cover Claude conversations running on users' machines. The endpoints serve Claude Enterprise organizations only, and coverage of some products is in beta.

| Value | Product |
| --- | --- |
| `cowork` | Cowork in Claude Desktop, on the user's machine |
| `claude_code` | Claude Code |
| `claude_science` | Claude Science |
| `claude_in_chrome` | Built-in chat of the Claude in Chrome extension |
| `office_agents/excel`, `office_agents/powerpoint`, `office_agents/word`, `office_agents/outlook` | Claude for Microsoft 365 in that app |
| `office_agents/google_docs`, `office_agents/google_sheets`, `office_agents/google_slides` | Claude add-in for that Google app |
| `office_agents` | Claude for Microsoft 365 or a Google add-in; app not recorded |
| `null` | Product not recorded |

**Two levels of "not recorded."** `null` says nothing about the product. Bare `office_agents` narrows it to two families without choosing between them, and no other part of the response resolves the choice. Labeling it as Microsoft 365 would be a guess.

**The prefix is shared.** Microsoft and Google values all begin with `office_agents/`, so the family is identified by what follows the slash.

**The date to remember.** The API started recording the three Google values on October 5, 2026. A Google add-in session whose most recent activity fell on or before that date can show bare `office_agents`.

**The value can move.** It is taken from the session's most recent activity. If a user returns to such an older session in Google Slides, the field switches to `office_agents/google_slides`.